A 404 from the Claude API can come from a misspelled model ID, while a 400 can come from a conversation that begins with the assistant's turn. For the 404, correct the `model` value to a real ID, for example `claude-opus-5-6`. For the 400, make sure that the first entry in `messages` carries the role `user`, as in this fragment:

```json
{"messages": [{"role": "user", "content": "Summarize this text."}]}
```